When containment shows that suspect parts are at a customer or beyond one, an escape notification gets drafted automatically, measured against the contractual clock for that notice. Reaching that finding involves recording the nonconformance against the requirement it missed, scoping how many parts are suspect, and assigning each part among five containment locations. In Anthropic's Claude for Manufacturing plugin, this is the first step of the `supplier-escape-to-alternate-source` chain, and the skill responsible is `ncr-writeup`.